Luis has just fixed a rounding bug in the tip calculator of a restaurant ordering app written in Dart. The same bug came back once before, after a colleague changed the function, and he wants something in place that will catch it next time.

The dart-add-unit-test skill in the Dart and Flutter plugin for Claude fits this job. It writes and organizes unit tests for functions, methods and classes, and it does so using `package:test`. The skill is meant for two occasions: creating new logic and fixing bugs. Its stated aim is to keep code correct and regression-free, meaning that old bugs do not return. Luis's bug fix is the second case, and a new discount class that he adds later would be the first. The plugin is the official Claude plugin for Dart and Flutter, found in the Claude plugin marketplace.